**Delegating the hunt for prefix check failures to an agent**

On Claude models with preserved thinking, a request can get a 400 error when `system`, `tools`, or an earlier message differs from what preceded a thinking block. That comparison is the prefix check. An agent can find the offending code for you. Any coding agent can be asked to fix every spot that makes such changes between requests. Claude Code users run `claude update`, open the repository where requests are built, and enter this prompt:

```text
/claude-api preserved-thinking-migration
```